**Guiding Claude with sample input/output pairs**

A prompt for Claude can do more than describe the response you want. It can also show one, by including a sample input next to the ideal output for that input. Such pairs steer how Claude responds, and few prompt engineering techniques are as effective. The approach goes by the names "one-shot" or "multi-shot" prompting.